**Q: We have two Claude in Microsoft Foundry deployments, one hosted on Anthropic and one hosted on Azure. Do user profiles get set up the same way for both?**

Treat them separately. For the deployment hosted on Anthropic, create your user profiles (the records that attribute requests to end customers) in an organization on the Claude API. They can't be created on Foundry, because Microsoft Foundry doesn't offer the `/v1/user_profiles` endpoints. That Claude API organization's credentials are only for managing profiles, and your requests to Claude keep using your Foundry credentials.

For the deployment hosted on Azure, those instructions don't apply as written. Get in touch with your Anthropic account team before that deployment sends any user profile IDs.